**Q: I've run privilege reviews for years, so I assume I can treat the green checkmarks from the Claude privilege log skill as verified and only look at the flags. Fair?**

Not as verified. The privilege-log-review skill in Anthropic's claude-for-legal litigation-legal plugin states that it does not guarantee correctness on its ✅ calls, the mark for confidently privileged entries. It describes itself as a first pass and says the attorney is responsible for the log. The ✅ bucket is meant for clear cases, such as a communication between client and outside counsel seeking or providing legal advice with no third parties copied. The report gives ✅ entries as a count, with the list available on request, so an attorney who wants to check them can ask for it.